Yusuf, a freelance developer, rewrote how a piece of the Anthropic SDK for Python handles a response, and now some test assertions are stale. He is unsure whether he also needs to refresh the recorded network traffic.

CONTRIBUTING.md in anthropics/anthropic-sdk-python says some tests capture snapshots of the HTTP requests they make. Those are refreshed with the `--http-record` flag:

```bash
./scripts/test --inline-snapshot=fix --http-record -n0
```

Sometimes it makes sense to update only the inline snapshots and leave the HTTP snapshots alone. The document says this is useful when the endpoint hasn't changed, but the code handles the response differently and the assertions need updating. That describes Yusuf's case, so he drops `--http-record`:

```bash
./scripts/test --inline-snapshot=fix -n0
```

In both commands, `-n0` disables parallel execution.